A DevOps contractor for a game studio is writing a check on the values that Terraform returns about Claude Tag. When a setting is attributed to a channel, he needs to know how that channel is identified so that his pattern matches.

In the `anthropic_beta_claude_tag_slack_workspaces` data source of the Anthropic Terraform provider, which is in public beta, `sources` names the settings level each setting comes from. One of the levels is `slack_channel`, found under both `items.sources.enabled` and `items.sources.environment_id`. In both places it holds one read-only String, `slack_channel_id`, the channel's identifier, which starts with `slch_`. The two paths are:

```
items.sources.enabled.slack_channel.slack_channel_id
items.sources.environment_id.slack_channel.slack_channel_id
```

His pattern should look for the `slch_` prefix. Slack's own channel identifiers, which start with `C` or `G`, appear under the `slack_grid_channel` level instead.